# Lab Notebook: Getting a Test Suite Green on Anthropic Python SDK v1.0

These notes follow one engineer upgrading a service that calls the Claude API through the Anthropic Python SDK. Version 1.0 of that SDK was released on August 20, 2026.

**09:10.** The CI image still ran Python 3.9. SDK v1.0 set 3.10 as the oldest version it supports, so I raised the interpreter before touching any code.

**09:45.** Our HTTP mocking library works by patching `httpx`. In v1.0 the SDK's HTTP layer moved to `httpx2`, a maintained fork with a compatible API. The remedy for mocking and tracing libraries of this kind is one call at startup, which I added to both the application entry point and the test setup:

```python
import httpx2

httpx2.alias_httpx()
```

**10:20.** One module built its own `Timeout` and transport from `httpx`. Under v1.0 those objects, along with any custom `http_client`, have to come from `httpx2`. A second module used `DefaultHttpxClient` and needed no edit, because those helpers were unchanged.

**11:05.** An async test read a result obtained through `.with_raw_response`. On the async client, v1.0 made parsing that result an awaited call:

```python
parsed = await response.parse()
```

**11:40.** The remaining work concerned long-deprecated features that v1.0 removed. I deleted `temperature`, `top_p`, and `top_k` from our Messages calls, since those methods no longer have the parameters. The tool runner's client-side `compaction_control` was also removed, so that setting came out. A helper written against the legacy Text Completions API had no callers left, and v1.0 dropped that API as well, so I deleted the file.